**Questions and answers: where coding agents save time**

*Do AI coding agents help only with writing code?*
Not according to Anthropic's 2026 State of AI Agents Report. Organizations reported time gains at nearly identical rates in four areas of the development lifecycle: code generation (59%), research and documentation (59%), code review and testing (59%), and planning and ideation (58%).

*Which activities came in lower?*
Three were slightly behind. Bug fixing and debugging stood at 54%, code refactoring and modernization also at 54%, and codebase navigation at 52%.

*Did companies of every size see the same benefit?*
No. Startups and small and mid-sized businesses (SMBs) reported time gains less often than larger organizations in each activity. For code generation, 40% of startups and SMBs reported gains, against 63% of mid-market companies and 62% of enterprises. For codebase navigation, the figures were 35%, 53% and 56%.

*What does the report conclude from such an even spread across activities?*
It suggests that teams are finding value wherever they apply these tools. Success, in the report's words, is therefore less about picking the "right" use case and more about systematic adoption.

*Why would applying agents throughout development matter more than speeding up coding alone?*
The report argues that gains compound when agents are integrated across the full development process. What might be a 10–15% improvement in coding speed can then become meaningful acceleration of entire project timelines.